**Unexpected sandbox access to one-character paths in Claude Code**

A sandboxed command that can open `app/g` or `app/s` may be getting that access from an entry meant only for the directory `app/[slug]`. Claude Code reads the bracketed part as the literal name and also as a match for a single character taken from `slug`. Linux and WSL2 apply the double reading in `allowRead` and `denyRead`, and macOS applies it in all the `sandbox.filesystem` lists. The extra access arises when `./app/[slug]` is in `allowRead` on any of these platforms or in `allowWrite` on macOS. Give such paths a different name if they should stay out of reach.